**Worked example: a weekly competitor report with Claude Managed Agents**

A product team wants a report on twenty competitors every week, written to a consistent standard. Five features of Claude Managed Agents divide up the work.

**Starting the run.** Nobody wants to launch the job by hand, so the team uses a scheduled deployment. A cron schedule determines when the agent runs, and the agent starts its own sessions.

**Gathering material.** The agent toolset includes web search and web fetch for finding and retrieving pages. Its other built-in tools are bash, read, write, edit, glob and grep, and write and edit suit the drafting of the report file in the sandbox.

**Splitting the research.** Twenty competitors make a natural case for multiagent orchestration, which lets the session's agent pass work to other agents, either as subagents or in workflows. It can also consult an advisor model. A dynamic workflow suits the fan-out: it is a program, written by the agent, that runs many agents in the background and combines their results.

**Holding the quality bar.** The team defines an outcome, meaning a target result for the session accompanied by a rubric. Their rubric asks for pricing changes, new releases and a source for each claim. A separate grader applies the rubric to the agent's work and keeps checking until the target is met.

**Finding out what happened.** A webhook notifies the team's HTTPS endpoint about events such as a change in the session's status, which gives their application a cue to look for the report.